One tool call, no budget and nothing else waiting on the client: under those three assumptions, a Python async tools program for Claude Managed Agents (beta) needs only two ways to stop reading its stream. It stops when the session idles for any reason besides a pending call, and it prints that reason first:

```python
if event.stop_reason.type != "requires_action":
    print(f"Session idle: {event.stop_reason.type}")
    break
```

That check belongs under the `session.status_idle` case. If the turn completed, the last printed line reads `Session idle: end_turn`. The other exit is a plain `break` on `session.status_terminated`.